**Q: As far as I can tell, Zoom Whiteboard MCP only creates and reads boards, with no tool that updates anything. Am I missing one?**

You are missing one: `update_a_whiteboard_metadata`. This Zoom Whiteboard MCP tool updates a whiteboard's metadata, and it is the only tool with "update" in its name among the eight in the catalog kept by the Zoom plugin, a partner-built plugin in Anthropic's knowledge-work-plugins repository.

The plugin's Whiteboard MCP guide marks `update_a_whiteboard_metadata` as available on the Whiteboard MCP surface and says to validate its request schema before use. It is not one of the two tools marked as covered by the guide's read workflow, which are `list_whiteboards` and `get_a_whiteboard`.